**A teammate pasted our `ANTHROPIC_ENVIRONMENT_KEY` into a chat thread by accident. We self-host Managed Agents sandboxes. What now?**

Rotate it. That key (`sk-ant-oat01-...`) grants access to your environment's work queue, and exposure is the trigger for rotation. Environment keys are created in the Console with "Generate environment key", on the environment's page.

Don't plan on Anthropic shutting the key off quickly for you, because Anthropic cannot fast-revoke a leaked environment key. With a self-hosted environment, custody and rotation of this credential are your responsibility.

For the replacement, keep the value in a secrets manager. An SDK worker needs the new key in both places it's used: `auth_token=` (Python) or `authToken` (TypeScript) on the client, and `environment_key=` or `environmentKey` on `EnvironmentWorker`.